Sending a published digital flipbook to someone by email, with the Flipsnack workspace's brand settings applied, is a task that can be done from Claude. The sender needs to be an admin of a Flipsnack workspace that has a paid plan. Email sharing of a published collection is among the capabilities of the Flipsnack connector, found in the Claude marketplace.